Linked billing, a beta feature on the Claude API that lets customers pay for a product's Claude usage through their own Claude organization, supports 20 models:

- Fable: `claude-fable-5-2`, `claude-fable-5-1`, `claude-fable-5`
- Mythos: `claude-mythos-5-2`, `claude-mythos-5-1`, `claude-mythos-5`, `claude-mythos-preview`
- Opus: `claude-opus-5-6`, `claude-opus-5-5`, `claude-opus-5`, `claude-opus-4-8`, `claude-opus-4-7`, `claude-opus-4-6`, `claude-opus-4-5-20251101`
- Sonnet: `claude-sonnet-5-6`, `claude-sonnet-5-5`, `claude-sonnet-5`, `claude-sonnet-4-6`
- Haiku: `claude-haiku-5-5`, `claude-haiku-4-5-20251001`